Hamid's company sells online fitness classes, and its video rooms are built with Zoom's Video SDK rather than ordinary meetings. He wants a server to receive the live feed from each class, so he copied a handler written for meetings and wonders which names must change.

Three things differ, according to the `zoom-rtms` skill in the partner-built Zoom plugin for Claude. For Video SDK sessions, Zoom Realtime Media Streams (RTMS) uses the webhook events `session.rtms_started` and `session.rtms_stopped`. The payload identifies the session by `session_id`, not by the `meeting_uuid` that meetings and webinars use. The app type is a Video SDK App, not a General App.

Hamid updates the event names and the ID field in his handler and uses a Video SDK App with the RTMS feature enabled. Once connected, the core signaling/media socket model is shared across products.